**`Couldn't verify your organization's policy for cloud sessions`**

```text
Couldn't verify your organization's policy for cloud sessions. Check your network connection and try again.
```

Claude Code prints this when it couldn't load your organization's cloud-session policy and the request for that policy hasn't finished. Check your network connection and try again. If you are inside a session, restart Claude Code first. Before v2.1.296, the same message also covered policy requests that had already failed.